A general counsel needs to brief the executive team on a closed investigation on Monday and bring an outside law firm up to speed on Tuesday. She wonders whether a single write-up could serve both groups, and the HR team as well.

The `/investigation-summary` skill in the `employment-legal` plugin of Anthropic's claude-for-legal repository drafts a separate version for each of these readers, and the versions differ in depth. Leadership summaries are high-level. Outside counsel briefings include full context. HR summaries contain no privilege analysis.

For Monday she runs `/employment-legal:investigation-summary [matter name] leadership`, and for Tuesday she runs the same command with `outside-counsel`. The HR version takes `hr`. All three are drawn from the privileged investigation memo, and all three are drafts that a lawyer reviews before relying on them.